# Troubleshooting: a Claude Code plugin agent loads with the wrong name or description

These entries cover subagents that a Claude Code plugin defines as Markdown files under `agents/`. Frontmatter is the block of fields between the `---` lines at the top of such a file. The examples use a plugin called `my-plugin`.

**The description reads `Agent from my-plugin plugin`.** Claude Code couldn't parse the frontmatter. The agent can still load in that state, which makes the fault easy to miss, but every field is ignored and the agent takes its name from the file. Run `claude plugin validate .` in your shell from the plugin directory to find the affected files.

**The description is correct, but the agent is named after its file.** Check whether `name` is present and how long it is. A `name` of more than 256 characters is discarded, and the agent is treated as though the field were missing.

**Setting `name` didn't remove the folder from the scoped name.** This is the intended behavior. With `name: audit` in `agents/review/security.md`, the agent loads as `my-plugin:review:audit`, because the field swaps out only the segment that came from the file name.

**You aren't sure a field is supported.** Compare it with the list that plugin agents accept: `name`, `description`, `model`, `effort`, `maxTurns`, `autoCompactWindow`, `tools`, `disallowedTools`, `skills`, `memory`, `background`, `omitClaudeMd`, `isolation`, `color`, and the `cacheTtl` key under `experimental`. For `isolation`, `"worktree"` is the single valid value.

After a fix, run `/reload-plugins` in the running session or start a new one.